Sofia's quoting tool, an MCP server for a print shop, works out a price in the first round, asks the customer about paper type, and finishes in the second. The price rides along with the client as readable JSON, and she realizes someone could lower it before sending it back.

That carried value is `requestState` in Model Context Protocol proposal SEP-2322 (Multi Round-Trip Requests, created 2026-02-03): a server-defined string that the client echoes on retry. When tampering is a concern, as it is here, servers SHOULD encrypt the field to ensure both confidentiality and integrity. The algorithm is the server's choice, and the proposal gives AES-GCM and a signed JWT as examples.

Sofia can pick AES-GCM, encrypt the state before returning it, and decrypt it on the retry. Well-behaved clients are unaffected, since they treat the string as opaque. Her server still MUST validate the state every time.